The error saying that `fallbacks` isn't supported with the middleware is raised by the Claude SDK itself, before any request goes out. It appears when a request includes the `fallbacks` parameter and the client also has client-side fallback middleware, a beta Claude Platform feature that retries refusals on listed models. Since both do the same job, the SDK rejects the combination. Remove `fallbacks` from the request, or send it from a client that has no middleware.